A new URL, new headers, and a changed body are what a cURL request needs in order to reach Claude Models on Google Cloud (Anthropic managed) after being written for Claude Models on Google Cloud (Google managed). SDK code takes less editing. After you swap the import and client, review the model IDs and confirm that the new offering supports each feature your code relies on. Apart from those two items, your SDK's Messages API calls keep their existing form.